**Questions and answers on the Zoom plugin's Windows Meeting SDK samples**

*What sits at the top of the sample `AudioEventListener.h`?*
In the Zoom plugin's architecture guide for the Zoom Windows Meeting SDK, the file includes `<windows.h>` first, then `<cstdint>`, then `<meeting_service_components/meeting_audio_interface.h>`, and finally `<iostream>`. It follows those with `using namespace ZOOM_SDK_NAMESPACE;`.

*How does the sample connect to meeting audio?*
It asks for the audio controller with `meetingService->GetMeetingAudioController()` and, if that pointer is null, prints an error and returns. It then registers the listener with `audioCtrl->SetEvent(new AudioEventListener())` and joins VoIP with `audioCtrl->JoinVoip()`. Success is detected by testing the returned `SDKError` against `SDKERR_SUCCESS`.

*Does the sample unmute when the host requests it?*
Yes. `onHostRequestStartAudio(IRequestStartAudioHandler* handler)` handles the host's request, and once the handler is known to be non-null the sample calls `handler->Accept()`. An app whose logic calls for declining can use `handler->Ignore()` instead.

*Where are the chat interfaces declared?*
The guide points to `meeting_chat_interface.h`. Its listener, `IMeetingChatCtrlEvent`, declares `onChatMsgNotification(IChatMsgInfo* chatMsg)`. Its controller, `IMeetingChatController`, declares `SetEvent(IMeetingChatCtrlEvent* pEvent)` and `SendChatTo(const wchar_t* receiver, const wchar_t* content)`.

*How does the chat sample read and send messages?*
Inside `onChatMsgNotification`, it takes the sender from `chatMsg->GetSenderDisplayName()` and the text from `chatMsg->GetContent()`, and writes both to `std::wcout`. For sending, it gets the controller, attaches a `ChatEventListener`, and passes wide-string literals:

```cpp
IMeetingChatController* chatCtrl = meetingService->GetMeetingChatController();
chatCtrl->SetEvent(new ChatEventListener());
chatCtrl->SendChatTo(L"everyone", L"Hello from bot!");
```